One round trip or N of them is the difference between parallel and sequential design generation for a business owner waiting on Canva results. Creating designs singly adds a wait for each. Sending a whole batch of requests together, and offering the choice only when all jobs are done, reduces that to one. The parallel approach is what Claude is instructed to use by canva-creator, a skill in Anthropic's small-business plugin.